An organization that wants a full Claude product with single sign-on (SSO), admin controls, and native integrations can have the charges go through Amazon Web Services (AWS). Both seats and usage are billed that way. Anthropic calls this option Claude Enterprise in AWS Marketplace, and it appears as a rollout path in the company's on-demand webinar "Enterprise Transformation with Claude on AWS: Paths to Production".